A platform architect plans to keep adding procedures to an internal agent and wants to know whether anyone has reached the point where too many similar ones confuse it.

Vercel's experience gives one data point. Its data science agent, d0, runs on about 100 skills, the captured procedures the agent recalls. Andrew Qu, Vercel's Chief of Software, said Vercel found that Opus, specifically Opus 4.8, is very good at matching intent to skills. At the time of his interview with Anthropic, Vercel had not hit a ceiling where the agent reached for the wrong skill, and had not reached a point where skills collide and one must be removed. Qu expects that to change: "I'm sure we'll get there eventually." He also credited very descriptive skill titles and descriptions.